At a publishing house on a Claude Enterprise plan, most staff are well served by whichever model Anthropic recommends, but the six-person research desk wants to begin on a different one. The administrator doesn't want to move two hundred people to suit six.

Claude Enterprise allows a default model at two levels. The organization default covers every member. A custom role default covers the members assigned to that role, and it takes precedence over the organization default. The administrator can leave the organization on "Use Anthropic's recommended default" in Organization settings > Models, then open the research desk's custom role and choose a default model on its Models tab. Custom roles affect only members whose role is set to "Custom"; those with the User, Admin or Owner role follow the organization setting.